**What a reference withstands**

A reference in Claude's browser use tool (`browser_toolset_20260801`) is a tag such as `ref_4` that identifies an element returned by `read_page` or `find`. It is the preferred target whenever the page offers a usable accessibility tree. A layout shift or reflow leaves it intact, whereas a pixel coordinate becomes fragile once content moves. It also gives Claude a way to operate a control that a pointer has trouble clicking. The advantage depends on the tree: content that the tree doesn't describe still needs coordinates.